**`routes`: adding an authorization server to an MCP tunnel**

The `routes` key in an MCP tunnel's proxy configuration maps route names to internal addresses, and it is where the OAuth authorization server route for Claude Enterprise goes. With Helm, Argo CD, or `kubectl apply`, add the entry under `gateway.config.routes` in the chart values. With Docker Compose, add it under `routes` in `config/mcp-proxy.yaml`, then add its name under `servers` in `config/tunnel-client.yaml`, as in `- name: auth`. Here `docs` is the MCP server and `auth` is the authorization server:

```yaml
routes:
  docs: http://docs-mcp.example.corp:8080
  auth: https://sso.example.corp:8443
```